**Worked example: reading a successful Inference hooks connection test**

An owner of a Claude Enterprise organization is setting up Inference hooks, which hold prompts and tool calls until an AI security server returns allow or deny. At first she can't enable **Enforce verdicts**: it shows a **Requires endpoint** badge. She clicks **Configure**, enters her server's `https://` address as the **Endpoint URL** in the **Set up endpoint** dialog box, and saves.

After storing the signing secret, she clicks **Test connection**, which sends a synthetic prompt. The test succeeds and reports a deny verdict.

**What she has learned.** The server replied in time with HTTP 200 and a valid verdict body. A different status, a redirect included, would have shown "Non-200 status". A bad body would have shown "Unparseable response", and silence past the limit would have shown "Timeout". The deny deserves investigation, because it may reveal a deny-everything default, which the test surfaces before enforcement begins. The round-trip time shown was measured by Anthropic for that single request on a new connection, handshake included.

**What she hasn't learned.** She also plans to use file checks, which are in beta. The test sends no file frame (the frame her server handles for an uploaded file), so the verdict proves only that the server answered. Whether it inspects file frames or accepts large request bodies remains untested.

**What she sets next.** Under **Failure handling**, **Mode** covers an unreachable server or timed-out verdicts. **Block the request** halts inference (fail closed), and **Allow the request** passes the request to the model uninspected (fail open). The remaining option, **Shadow mode**, serves rollout instead of failure policy. She selects **Block the request**.